A freelance web developer named Tomás wants a Claude Code hook, a piece of event-driven automation, that scans the file being worked on, but only when he has switched scanning on. He needs a working shape to copy.

The Temporarily Active Hooks pattern in the hook-development reference of the plugin-dev toolkit gives this script:

```bash
#!/bin/bash
FLAG_FILE="$CLAUDE_PROJECT_DIR/.enable-security-scan"

if [ ! -f "$FLAG_FILE" ]; then
  exit 0
fi

input=$(cat)
file_path=$(echo "$input" | jq -r '.tool_input.file_path')

security-scanner "$file_path"
```

The flag file, `.enable-security-scan` in the project directory, is the on switch. Without it, the script makes a quick exit. With it, `input=$(cat)` reads the hook input, `jq -r '.tool_input.file_path'` pulls out the path, and the example command `security-scanner` runs on that path. After creating or removing the flag file, Tomás has to restart Claude Code so that hooks recognize the change.